Agent Skills on Claude Platform on AWS come in pre-built and custom forms, both used through the Claude API's `container.skills` parameter. The pre-built PowerPoint, Excel, Word and PDF Skills work with no extra setup. The platform also provides the code execution tool (code runs in Anthropic's managed sandbox), every tool use capability, streaming over SSE (server-sent events), batch processing for high-throughput work, and the Files API for uploading and referencing files across requests.